Dynamic sheets are a Claude Sheets feature for working with models, such as a financial model that Claude has built as a spreadsheet. They do two things. A user can test scenarios in the model by moving sliders, and a user can trace any number back to its formula. Anthropic announced dynamic sheets as one of the features newly usable when Claude Sheets reached general availability.